**Q: How can I tell whether Claude Code compacted my conversation while I was away?**

Look for the notice that idle compaction (summarizing a long conversation you've stepped away from) leaves behind. It differs by surface:

- **Terminal:** a line beginning `Compacted while idle, before the prompt cache expired`.
- **VS Code chat panel:** a notice containing `a summary written while you were away`.
- **Desktop app:** the same notice as in VS Code, placed inside a row whose label includes `Claude Code notice`.

In the desktop app, the row or its text may not be visible. If so, switch to the Verbose view mode to see it.